**Q: I run a small startup, and I get the sense that larger companies report more time savings from AI coding agents than shops like mine. True?**

That matches Anthropic's 2026 State of AI Agents Report. Startups and small and mid-sized businesses (SMBs) reported time gains from AI coding agents less often than larger organizations in every activity the survey listed. For code generation, 40% of startups and SMBs reported gains, versus 63% of mid-market companies and 62% of enterprises. For codebase navigation, the figures were 35%, 53% and 56%. Research and documentation was the strongest activity for startups and SMBs at 49%, which still trailed mid-market companies (62%) and enterprises (57%).